**Q: Which release of the TypeScript Claude Agent SDK added Claude Sonnet 4.6? Separately, memory climbs on our old version whenever the agent runs a shell command with huge output.**

Version 0.2.45 addressed both points. That release of the Claude Agent SDK for TypeScript added support for Claude Sonnet 4.6. It also improved memory usage for shell commands that produce large output: RSS (resident set size, the memory a process holds in RAM) no longer grew unboundedly with the size of the command's output. If your version predates 0.2.45, upgrading to that release or a later one brings both the Claude Sonnet 4.6 support and the memory improvement.